**What should a healthy response from `POST /v1/oauth/token` look like when an App Service app logs in to the Claude API with its managed identity?**

Expect three things: status `200`, an `access_token` that starts with `sk-ant-oat01-`, and an `expires_in` value counted in seconds. That response means Workload Identity Federation (WIF) accepted the Microsoft Entra token and issued an Anthropic access token in return.

Run the check from the Azure resource itself. With the Python SDK, the exchange happens once you supply a token provider:

```python
import os
import anthropic
import requests
from anthropic import WorkloadIdentityCredentials

def fetch_entra_token() -> str:
    r = requests.get(
        os.environ["IDENTITY_ENDPOINT"],
        headers={"X-IDENTITY-HEADER": os.environ["IDENTITY_HEADER"]},
        params={"api-version": "2019-08-01", "resource": "api://<APP_ID>"},
        timeout=5,
    )
    r.raise_for_status()
    return r.json()["access_token"]

client = anthropic.Anthropic(
    credentials=WorkloadIdentityCredentials(
        identity_token_provider=fetch_entra_token,
        federation_rule_id=os.environ["ANTHROPIC_FEDERATION_RULE_ID"],
        organization_id=os.environ["ANTHROPIC_ORGANIZATION_ID"],
        service_account_id=os.environ["ANTHROPIC_SERVICE_ACCOUNT_ID"],
        workspace_id=os.environ.get("ANTHROPIC_WORKSPACE_ID"),
    ),
)
message = client.messages.create(
    model="claude-opus-5-6",
    max_tokens=1024,
    messages=[{"role": "user", "content": "Hello from Azure"}],
)
print(next(b.text for b in message.content if b.type == "text"))
```

Replace `<APP_ID>` with the client ID of the app registration that represents the Claude API audience.